The Anthropic Terraform provider, which manages an Anthropic organization and Claude Managed Agents resources as code, requires Terraform 1.0 or later. One capability has a higher minimum: setting write-only secrets needs Terraform 1.11 or later. A configuration that sets no write-only secrets falls under the general 1.0 requirement stated in the provider's README.